**Counting braces in a Ruby Claude client's tracing hash**

When you set both a tracer provider and a content mode on an Anthropic Ruby SDK client, the argument contains two pairs of braces. The outer pair opens the OpenTelemetry settings and holds the provider. The inner pair holds the content mode, here the symbol `:content`. The key that introduces the inner pair is `traces:`, so the full shape reads `{tracer_provider: ..., traces: {content_mode: :content}}`, passed to the constructor as `open_telemetry:`.

```ruby
Anthropic::Client.new(open_telemetry: {tracer_provider: OpenTelemetry.tracer_provider, traces: {content_mode: :content}})
```